**Someone asked me to confirm "systems and environments" and "process knowledge" for an agent readiness check based on Anthropic's playbook. What do those two cover?**

Both are items in the readiness checkpoint that Anthropic's forward deployed engineering (FDE) team uses before assigning a dedicated team, and each must be in place or have a firm date. Systems and environments means that source systems and APIs are named, credentials and network paths are confirmed, and a test environment mirrors production, so that neither the MCP servers nor the prod environment is blocked later. Process knowledge means current standard operating procedures (SOPs), documented decision logic, and the edge cases that experienced people handle by instinct.